Suppose a Claude Enterprise organization has eight unarchived MCP tunnels plus two unarchived research preview tunnels in claude.ai. All ten use up a place, because only archiving takes a tunnel out of the total and research preview tunnels are counted with the rest. The organization has reached its cap of 10 tunnels, and at that point claude.ai displays "Limit of 10 tunnels reached".